**Our meetings are mostly slide decks, with the odd animated demo. How should I configure screen capture in Zoom RTMS?**

For static slides, the RTMS media-types reference in the Zoom plugin for Claude (anthropics/knowledge-work-plugins) offers this example, which is JPG at HD and 1 fps:

```javascript
const deskshareParams = {
  codec: 5,         // JPG (good for static slides)
  resolution: 2,    // HD
  fps: 1            // Low FPS for slides
};
```

Zoom RTMS screen share supports three codecs: JPG (5), PNG (6) and H.264 (7). The resolutions are SD (1), HD 720p (2), FHD 1080p (3) and QHD 2K (4). On frame rate, the plugin lists 1-5 fps for static content and 15-30 fps for animations, so your animated demos call for the higher range.